**Planning conversation: how much code will the tools in our Claude app need?**

*Two engineers estimate a travel assistant built on the Claude Messages API with the Python SDK.*

**Priya:** The assistant needs current news about destinations and access to our fare database. What do we have to build?

**Tomas:** For news, very little. Web search is a server tool, so Anthropic runs it. The entry in `tools` is a versioned `type` plus a `name`: `{"type": "web_search_20260209", "name": "web_search"}`. With that tool alone, a single request returns the cited results.

**Priya:** Can we declare the fare lookup the same way?

**Tomas:** No. That one is our function, which makes it a client tool that runs in our application. Its entry has a `name`, a `description` and an `input_schema` for the arguments.

**Priya:** And when Claude wants a fare?

**Tomas:** It returns a `tool_use` block. Something on our side runs the query and sends the output back in a `tool_result` block.

**Priya:** Do we have to write that exchange ourselves?

**Tomas:** We can, but the SDK has a tool runner. It executes our tools and passes the results to Claude automatically. We still write the fare function, and we skip the round trip code.

**Priya:** So web search never needs any attention from us.

**Tomas:** There is one exception, and it applies to us because we offer both kinds of tool. Claude can call several tools at once in a group of parallel calls. Seeing server tool results directly, without handling execution, is the rule unless Claude places the search in the same group as a client tool such as our fare lookup. Put that case on the test plan.